**Decision guide: which figure fits which data in the earnings-preview-beta report**

The HTML template of S&P Global's earnings-preview-beta skill (anthropics/financial-services repository) fixes a form for each kind of data. The template's helper functions are the only permitted way to create its Chart.js charts.

**Quarterly revenue and diluted EPS.** Call `createRevEpsChart` with 8 quarters. Revenue becomes bars read on the left axis, and EPS becomes a line read on the right axis.

**Profitability over time.** `createMarginChart` plots gross margin % and operating margin % as two lines, with the y-axis at 1 decimal place.

**Year-over-year revenue growth.** Check `financials.csv` first. A quarter qualifies only if its year-ago quarter is present too, so 8 quarters of data typically leave 4 bars, and labels for the other quarters should not be passed. `createRevGrowthChart` colors growth green and decline red and omits the legend.

**Revenue by business segment.** Use an HTML table, not a chart, with the columns Segment | Latest Q Rev ($M) | % of Total | y/y Change.

**Share price against competitors.** `createCompPerfChart` rebases every line to 100. The previewed company is drawn solid at `borderWidth: 3` and competitors are dashed at 1.5, which makes the subject easy to pick out at once.

**Valuation against competitors.** `createPEChart` draws horizontal bars of LTM P/E from highest to lowest, navy (#1a1a4e) for the subject and light blue (#85c1e9) for the rest, showing whether it trades at a premium or a discount. The template's sample input is:

```js
createPEChart('chart-pe-comp', [
  { label: 'COST', pe: 52.3, isSubject: false },
  { label: 'WMT', pe: 28.1, isSubject: true },
  { label: 'TGT', pe: 15.6, isSubject: false },
  { label: 'BJ', pe: 22.4, isSubject: false }
]);
```

**Several peer metrics together.** Use the competitor comparison HTML table (Ticker | Company | Mkt Cap ($B) | LTM P/E | NTM P/E | YTD % | 1-Yr %) and highlight the subject's row.